**Worked example: promoting a mobile app with Snapchat Ads – Automations.app**

Suppose that a small team wants more people to install and use its mobile app, and it plans to advertise on Snapchat. The team has added Snapchat Ads – Automations.app, a plugin from the Claude marketplace on claude.com. Three of the plugin's skills match three points in this imagined project.

**Step 1: from goal to brief.** The team begins with nothing more than its business goal. The skill `snapchat-ads-campaign-planning` is built for this situation, because it converts a business goal into a Snapchat Ads campaign brief. The team can expect the brief to state an objective, an optimization goal for the ad set, a KPI (key performance indicator) and a landing experience.

**Step 2: a look at the audiences.** Next the team defines audiences for its ad sets and wonders whether they overlap. It turns to `snapchat-ads-audience-review`, which examines ad-set audiences in Snapchat Ads. Overlap is one subject of that review, and the others are prospecting, retargeting and test design.

**Step 3: what happens around the install.** Once reports exist, the team wants to understand how its app campaign is measured. For this it uses `snapchat-ads-app-measurement`. The skill relies on aggregate reports as its input, and from them it reviews three things: app acquisition through Snapchat Ads, the install-to-event funnel and the way app attribution is set up.